A developer worried that a fallback model will write a long, costly answer after a refusal can restrict that one attempt. In server-side fallback, the Claude API beta that reruns refused requests on another model, the limit goes on the model's own entry in `fallbacks`. Two settings serve this purpose, and either one can be used: `output_config.effort` or `max_tokens`.